"Couldn't turn on personal connectors in channels. Try again." is an error that can appear on the **Launch Claude Tag** step while an organization sets up Claude Tag for Slack. The message means that the launch didn't finish. The remedy is to click **Launch Claude Tag** again so that the step can complete.